**One long problem can produce a whole average saving**

About half an hour of code execution per attempt, on a single problem out of 70, was enough to create a 14% difference in average time on Anthropic's internal physics set. The long runs belonged to a single Claude Opus 5.5 agent at `medium` effort in its baseline setup. Removing that problem leaves the averages roughly equal. The comparison measured a "time matters" sentence added to the task together with an elapsed-time clock, shown to the model as text like `[elapsed 252s]`.